The setup banner in the Claude for Government organization admin portal, which reads **A few steps remain before your team can use Claude**, follows the state of the organization's required setup items. Once every required item is complete, the banner goes away. Its removal is not permanent: if a required item later becomes incomplete, the banner reappears on its own. A spend cap set too low is one example of a change that brings it back.